**Stop using your bucket: effect and order**

Stopping use of a customer-owned Amazon S3 bucket has a consequence beyond storage in Enterprise Frontier Safeguards (EFS), which is in beta on Claude Platform: once a workspace stops sending Sealed Safety Data to your bucket, that workspace leaves EFS. The procedure also has a fixed order. Begin by taking the bucket off every workspace that uses it. Removing Anthropic's access to the bucket is the last thing you do.